**Q: All we have are the 837 files our clearinghouse sends. How would the anthropics/healthcare fraud-detection skill turn those into tables?**

A: Following the skill's LOAD-CLAIMS guide, Claude first asks for a single file, any recent 837P or 837I, and looks at the start of it:

```
head -c 50k file.x12
```

In that sample it examines the ISA/GS/ST envelope and three loops: 2300 for the claim, 2400 for the line, and HI for diagnoses. The converter, `ingest.js`, later walks those X12 loops and fills the skill's canonical tables. Loop 2300 goes to `claims`, the SV1/SV2 segments of loop 2400 go to `claim_lines`, and HI goes to `claim_dx`.